**Q: How much new infrastructure would I need for an MCP server that fronts an existing workflow service with tasks? My own job store, persistence, monitoring?**

None of those, according to SEP-1686, the Model Context Protocol Tasks proposal created 2025-10-20. It stated that server implementers wrapping an existing workflow system don't need to build new state management, persistence or monitoring infrastructure. Their work is mapping the existing APIs to tasks, meaning requests that can be polled and whose results are fetched later.

The workflow service continues to manage its own state. That avoids two alternatives the proposal criticized: offloading polling to the agent, and building MCP servers that do nothing but poll other services. SEP-1686 is a historical record of the experimental feature in the `2025-11-25` specification.